**A no-thinking request that worked on Claude Opus 5 fails on Opus 5.5**

Upgrading a no-thinking Messages API request from Claude Opus 5 to Claude Opus 5.5 produces a 400, and so does a move to Claude Opus 5.6 or Claude Sonnet 5.6. Thinking is permanent on those three models, whatever effort the request sets. Claude Opus 5 allowed it to be switched off as long as effort stayed at `high` or below, with `xhigh` and `max` giving a 400. The setting at fault is `"thinking": {"type": "disabled"}`.